**Setup events after a channel setup error**

A request to the Claude Tag API can return a channel setup error and still leave setup events in the Activity Feed. The order of work explains it: the request set the Slack channel up before it returned the error. Any request that sets a channel up, including that one, records the pair `ccr_agent_created` and `ccr_agent_slack_binding_created`. The API is in beta and restricted to Claude Enterprise organizations, and the feed records only while the Compliance API is on.